**Worked example: connecting Datadog alerts to a Claude Code API routine**

Consider an on-call team on a Team plan that wants Claude to begin investigating as soon as an alert fires. The tool for this is an API routine, a Claude Code automation that is configured once and triggered by API calls. Routines launched in research preview on April 14, 2026.

The team creates the routine, which receives its own endpoint and auth token, as every routine does. A POST of a message to that endpoint returns a session URL. Anthropic's example prompt for this kind of routine reads:

```
Read the alert payload, find the owning service, and post a triage summary to #oncall with a proposed first step.
```

Next, the team points Datadog at the routine's endpoint. Anthropic reported this pattern, alert triage, among early users: Claude pulls the trace, correlates it with recent deployments, and has a draft fix waiting before on-call opens the page.

Anything that can make an HTTP request can call a routine, including alerting, deploy hooks and internal tools. Anthropic reported two more early patterns built this way. For deploy verification, the CD pipeline posts after each deploy, and Claude runs smoke checks against the new build, scans error logs for regressions, and posts a go/no-go to the release channel. For feedback resolution, a docs feedback widget or internal dashboard posts the report, and Claude opens a session against the repo with the issue in context and drafts the change.

Finally, the team checks its limits. Team and Enterprise users can run up to 25 routines per day, against 15 for Max and 5 for Pro. Routines draw down subscription usage limits just as interactive sessions do, and runs beyond the daily limits are possible with extra usage.